**`resume` and `continue` when the session store is empty for the session**

`resume`, `continue: true`, and `continue_conversation=True` behave differently when an attached `SessionStore` (the Claude Agent SDK's external transcript mirror) has nothing for the session. In every case the SDK runs under your real config directory.

- `resume`: both the TypeScript and Python SDKs pass the ID to the subprocess, which resumes the local transcript exactly as `resume` does without a store.
- `continue: true` in TypeScript: the SDK starts a fresh session.
- `continue_conversation=True` in Python: the SDK continues from the newest local session.